The root changelog of anthropics/anthropic-sdk-csharp, the Anthropic C# SDK repository, works as an index. It names the seven packages in the workspace (Anthropic, Anthropic.Bedrock, Anthropic.Foundry, Anthropic.Vertex, Anthropic.Aws, Anthropic.GoogleCloud and Anthropic.Mcp), gives each a brief label, and sends readers to the individual changelogs. It carries no release notes itself, because each package maintains its own changelog with that package's release notes and version history.